Signed value, collected and balance due are the figures on a Trussi worksheet, and a roofing business can have Claude review those worksheets along with profit analysis and insurance supplements. Revenue by month, accounts receivable (AR) and collections, and the performance of marketing channels can be pulled as well. The data comes from the Trussi roofing CRM (customer relationship management system) through Trussi AI, a plugin in the Claude marketplace.